Operators who want shutdown signals handled out of the box have an option among self-hosted Claude Managed Agents (beta) workers. With it, either SIGINT or SIGTERM leads to the active tool call being canceled, an error result being posted for it, and the work item ending up `stopped`. The SDK's `EnvironmentWorker` requires your own code to cancel it; the worker that manages both signals unaided is the `ant` CLI.